**Q: If the engine already has `$.telemetry`, Claude Code's telemetry mod leaves it in place rather than overwriting it. Correct?**

Correct. In its `engine.create` hook, the `telemetry` mod builds its sender over `await next(e)`, the result of the steps beneath it. The step then hands up this object:

```ts
{ ...{ telemetry }, ...beneath }
```

Here `telemetry` is the mod's own noun (a member of the `$` interface that hooks receive), and `beneath` is what the lower steps returned. Since `beneath` is spread last, its properties win. An engine that has its own `telemetry` keeps it, and the mod's version is added only on an engine that has none. Nothing beneath is replaced in either case.